**Q: New to this. My Zoom bot saved a file called video.yuv. How do I watch it or turn it into an MP4?**

That file holds raw YUV frames captured from the Zoom SDK. The Raw Recording guide in the Zoom plugin, a partner-built plugin in Anthropic's knowledge-work-plugins repository, uses `ffplay` to play such a file and `ffmpeg` to convert it. Both commands state the frame size, the `yuv420p` pixel format and the `rawvideo` format, and the conversion encodes with `libx264`:

```bash
ffplay -video_size 640x360 -pixel_format yuv420p -f rawvideo video.yuv

ffmpeg -video_size 640x360 -pixel_format yuv420p -f rawvideo -i video.yuv -c:v libx264 output.mp4
```

The `640x360` value is an example. The guide says to adjust the dimensions to match your actual output.